Web access arrives unasked in Claude Managed Agents when the prebuilt toolset is declared with only its type. A developer who wanted just `bash`, `read`, `write`, `edit`, `glob` and `grep` ends up with `web_fetch` and `web_search` too, eight tools in total. The fix is to list both web tools explicitly as off on the `agent_toolset_20260401` toolset, using `configs: [{name: web_fetch, enabled: false}, {name: web_search, enabled: false}]`. This is the recommended setup for a new agent.